Does the Claude model in production have a newer version? A yes means testing that upgrade before anything else, and a no means sweeping effort levels on the model already running. Those first steps open a wider set of controls that also includes re-running failures at a higher setting, budgets and caps, and an elapsed-time clock. Together with model choice and effort, these are the five levers for trading cost against intelligence on one model.